**Reading `^I` and `$` in `/etc/synthetic.conf`**

`^I` marks a tab and `$` marks a line end in the output of `cat -et /etc/synthetic.conf`, the check to run on macOS before adding the `mnt` entry for memory stores in Claude Managed Agents self-hosted sandboxes (beta). Seeing `mnt^ISystem/Volumes/Data/mnt$` means the entry exists, so move on to creating the link. Any other line beginning with `mnt` means stop, because something else on the Mac already defines `/mnt`. A final line lacking `$` has to be ended before you add anything:

```bash
echo | sudo tee -a /etc/synthetic.conf
```